**Assembling a GET request for Claude API usage or cost data (Python)**

Fetching an organization's usage or cost report takes a GET request whose options are in the query string. Put the Admin API key in `x-api-key`, set `anthropic-version` to `2023-06-01`, and set `Content-Type` to `application/json`. Append the endpoint path to `https://api.anthropic.com/v1/organizations`, which is the base URL of the Usage & Cost Admin API. Here `params` is a dictionary of query options:

```python
response = requests.get(
    "https://api.anthropic.com/v1/organizations/usage_report/messages",
    headers={
        "anthropic-version": "2023-06-01",
        "x-api-key": os.getenv("ANTHROPIC_ADMIN_API_KEY"),
        "Content-Type": "application/json",
    },
    params=params,
    timeout=30,
)
```